**Which capitalization does my SDK use for web tool fields?**

The first letter depends on the language. A Go or C# developer configuring web tools in Claude Managed Agents (beta header `managed-agents-2026-04-01`) capitalizes it, in PascalCase: `Configs`, `AllowedDomains`, `BlockedDomains`, `AllowedHosts`, `UserLocation` and `MaxContentTokens`. Someone writing PHP or Java starts in lowercase, in camelCase: `allowedDomains`, `blockedDomains`, `allowedHosts`, `userLocation` and `maxContentTokens`. These are the fields otherwise written as `configs`, `allowed_domains`, `blocked_domains`, `allowed_hosts`, `user_location` and `max_content_tokens`.